An empty cell in a trade study matrix invites a guess, and weights that miss 100 invite a silent rescaling. Both shortcuts are ruled out. The missing score is reported as a gap and no value is imputed, and the weight problem is reported rather than normalized without notice. These are two of the edge cases defined by the `trade-study-report` skill in the Claude for Manufacturing plugin.